**My app has a dropdown with Slides, Spreadsheet, Document and PDF. What do I send to the Claude API for each choice?**

Map each option to a `skill_id`. That field, inside an entry of the Messages API's `container.skills` list, picks the Anthropic-managed Agent Skill for the kind of file you want. Use `pptx` for a PowerPoint presentation, `xlsx` for a spreadsheet, `docx` for a Word document and `pdf` for a PDF. In Python:

```python
SKILL_IDS = {
    "Slides": "pptx",
    "Spreadsheet": "xlsx",
    "Document": "docx",
    "PDF": "pdf",
}

container = {
    "skills": [{"type": "anthropic", "skill_id": SKILL_IDS[choice], "version": "latest"}]
}
```

Here `choice` is the dropdown value. Whichever Skill is picked, keep the code execution tool in `tools` and use a model that supports it, such as `claude-opus-5-6`.